A payer's network negotiator has base agreements that were each amended several times. She worries that an answer will report an old notice period as current when a later amendment replaced it.

The Contract Reasoning skill in Anthropic's experimental Claude for Healthcare plugin addresses this in `sweep.mjs`, its extraction script. By default it runs one extraction per document. With the `--groups` option it runs one per amendment family (a base contract with its amendments), so supersession is resolved where the chain is visible.

The skill's README reports measurements behind this. Across the extraction models it tested (opus, fable, sonnet and haiku), grouping a family into one call lifted chain resolution to ~87–93%. Per-document reading resolved only 53–64% of chains and asserted a displaced base term in 80–98% of the families that have one.